# Decision guide: should a workflow be served with the MCP Skills extension?

The Model Context Protocol (MCP) has an official extension, `io.modelcontextprotocol/skills`, for serving skills from a server. A skill is a directory with a `SKILL.md` file and optional supporting files. Four questions help in deciding whether to adopt the extension.

**Does the workflow have the right shape?** Skills are useful when a workflow is reusable and either combines several tools or requires supporting references. Document processing and code review are examples. Delivered over MCP, the instructions remain with the service they describe, and clients can discover workflows from metadata and fetch instructions and supporting files only when needed.

**Is support available in the SDK and host you use?** The specification is published in the modelcontextprotocol/ext-skills GitHub repository, SEP-2640 is Final, and the Skills Over MCP Working Group maintains the extension. SDK and host support, however, is still being implemented. Consult the client support matrix and the implementations list for current coverage.

**Do you depend on a particular way of invoking the skill?** The extension does not mandate one. Host applications determine how the model and the user see skills. Selection may be made by the model on the basis of names and descriptions, or explicitly by the user.

**Must your URIs change?** Not necessarily. The `skill://` scheme is what servers SHOULD use, as in `skill://code-review/SKILL.md`, yet they MAY use another. Hosts, for their part, MUST NOT treat the URI scheme alone as proof that a resource is a skill.